**I'm new to Claude Code mods. I have a colors mod called `paper` for the Desktop app. Where do I put code so my own messages change color with light and dark mode?**

Open the mod's `register.js` and add these lines between the `makeColors` call and the `register` function. Here `theme` is the theme that `makeColors` returns:

```javascript
Object.assign(theme.inputs.light, { 'bg-user-message': '#d9c4a0', 'text-user-message': '#2a241d' })
Object.assign(theme.inputs.dark, { 'bg-user-message': '#4a3a2b', 'text-user-message': '#f0e7d7' })
```

Put `paper` under `~/.claude/skills/` and move any other theme mods out of that directory. Start a new local session in the Claude Desktop app's Code tab and send a message. Your bubble is tan in light mode and brown in dark mode. If the mod also passes `style`, remove `color` and `backgroundColor` from `UserMessage` first, since they take precedence.